Two fields in the login console both mention "audience," and a developer at a ticket resale marketplace pasted the tool server's address into both.

In a Keycloak realm that accepts workload authorization grants from self-hosted Claude Managed Agents, the two fields take different values:

| Where | Field | Value |
| --- | --- | --- |
| Deployment's client, **Advanced** tab | **Custom audience mapping** | From the provider to the realm's issuer URL, such as `https://keycloak.example.com/realms/tickets` |
| Each client scope, **Mappers** tab | **Included Custom Audience** in an **Audience** mapper | The MCP server's URL |

The provider here is the identity provider that represents the deployment. To fix the mistake, the developer puts the realm's issuer URL in the client's mapping and leaves the MCP server's exact URL in every scope's mapper.